Two teammates each added a startup script to the same Claude Code project. Lena's reports the deployment target, and Ben's lists open issues pulled from their tracker. Lena worries that one will overwrite the other and starts merging them into a single script.

She doesn't need to. Both scripts are hooks, handlers Claude Code runs at lifecycle events, and when several hooks return `additionalContext` for the same event, Claude gets every one of the values.

Ben has a different question: one issue's text happens to contain the literal tag `<system-reminder>`, the same wrapper Claude Code puts around this context. If a string includes an opening or closing system reminder tag, Claude receives it in escaped form, so `<system-reminder>` arrives as `&lt;system-reminder>`.